A team moving an MCP tunnel (Claude Platform, research preview) into production should work from Anthropic's Deploy with Helm guide or its Deploy with Docker Compose guide. Someone who only wants to see Claude call a private MCP server from a local machine has a shorter route. That route runs the containers with Docker Compose and provisions the credentials manually, and it is the one laid out in the MCP tunnels quickstart.